**Q: I'm watching the Managed Agents event stream for some kind of memory event so I can log when the agent saves something. What's it called?**

Look for ordinary tool events. In Claude Managed Agents, the agent works with a mounted memory store (beta) through the standard agent toolset, so its reads and writes appear in the session's event stream as `agent.tool_use` and `agent.tool_result` events. They belong to whichever tool touched the mount. The store's location is in `mount_path` on the session's memory-store resource, which tells you which directory counts as memory. For an audit trail of changes, there are also memory versions: writes to a `read_write` mount create immutable versions attributed to the session.